**Decision guide: is the Chaser plugin for Claude relevant to your team?**

*Where does your team already work?* Chaser describes itself as "Slack-native" and says it was built for teams that already work in Slack. Task management and project tracking take place inside Slack. A team that spends its day in Slack conversations is the audience that Chaser's Claude marketplace listing addresses.

*Do you want to avoid a second tool?* According to the listing, Chaser lets a team handle the creation, assignment and tracking of tasks in the Slack conversations themselves, which replaces switching to a separate tool. Chaser's listing adds that there is no new app for people to learn and that no training is needed. Treat those points as the listing's claims about the product when you weigh them.

*Does the tool list match the actions you have in mind?* The plugin's listing names 11 tools and gives no further detail about them, so compare the names with what you need. In alphabetical order they are `tasks_acknowledge`, `tasks_complete`, `tasks_complete_for`, `tasks_complete_for_all`, `tasks_create`, `tasks_delete`, `tasks_info`, `tasks_list`, `tasks_log_time`, `tasks_reopen` and `tasks_update`. All eleven carry the `tasks_` prefix.

If your team works in Slack, prefers to keep tasks in its conversations and finds the actions it wants among those tool names, Chaser fits the case its listing describes. The plugin's page in the Claude marketplace offers an "Add to Claude" link, which opens in a new tab.